**Which IDs to store when you record Claude Tag Bundle attachments**

Suppose you keep a table with one row for every Bundle that you attach to a Slack channel or workspace through the Claude Tag API. The API is a beta, its header is `experimental-claude-tag-2026-10-21`, and access is limited to Claude Enterprise organizations. Each row corresponds to a Bundle target, `beta_claude_tag_bundle_target` on `beta/organization/claude_tag/bundles/targets`. Three columns deserve separate treatment.

**Target ID.** Save it as an opaque string. It isn't the channel's or workspace's ID, so it needs a column of its own. It makes a good primary key, because one Bundle paired with one channel or workspace always yields the same target ID, including after a detach followed by a new attach.

**Bundle ID.** This column is mandatory. A target doesn't record which Bundle it belongs to, and requests for the target take both IDs. In Python, the target ID is the first argument and the Bundle ID is a keyword argument:

```python
client = anthropic.Anthropic()

row = {
    "target_id": "btgt_011CZkZpBv9yQd6wKhAr8MnU1CZkZwPd5fSj8tMxUr3ZcH",
    "bundle_id": "capp_011CZkZjLP1cWxj5EtMmdgbq",
}

target = client.beta.organization.claude_tag.bundles.targets.retrieve(
    row["target_id"],
    bundle_id=row["bundle_id"],
)
```

**Channel or workspace ID.** Keep it for your own reporting, and never pass it where a target ID is expected.

If you join this table to a copy of the Bundle object (`beta_claude_tag_bundle` on `beta/organization/claude_tag/bundles`), you gain each Bundle's name, description, and instructions. The join still can't tell you what access a Bundle grants, because the Bundle object leaves that out.